**Sparing developers from `aws configure sso`**

Developers who already use the AWS CLI can reach Amazon Bedrock from Claude Desktop on 3P without running `aws configure sso`, provided that IT pushes the AWS config file with device-management tooling. That file lives at `%USERPROFILE%\.aws\config` on Windows and at `~/.aws/config` on macOS and Linux, and it must define the profile. Every device also needs AWS CLI v2. The app learns which profile to use from the managed configuration, where the profile's name is the value of `inferenceBedrockProfile`. This is the named profile approach.